Priya runs long refactoring jobs overnight with Claude Code, Anthropic's agentic coding tool for the terminal. Her launch script sets the retry delay limit for overloaded errors as high as it would go when she wrote it, and she wonders whether a larger number is accepted now.

It is, as of version 2.1.323. That release raised the maximum of the environment variable `CLAUDE_CODE_OVERLOADED_RETRY_MAX_DELAY_MS` from 64000 to 300000. The value in her script, 64000, was the old ceiling. On 2.1.323 she can set the variable as high as 300000 before she starts Claude Code:

```bash
export CLAUDE_CODE_OVERLOADED_RETRY_MAX_DELAY_MS=300000
claude
```

The changelog entry concerns the upper bound of the variable, so 300000 is the largest value that 2.1.323 allows.